**Q: Which connector gets Claude into Confluence? I want it to read our old RFCs.**

Use the Atlassian Rovo connector. Claude's access to Confluence comes through it, and it covers both Jira and Confluence. When you write a design doc in Claude Cowork, that connection does two jobs. Claude can look up prior RFCs and architecture pages, and it can write the new doc straight into your engineering space in Confluence. As with any connector, the permissions and access stay under your control. Ask for prior art explicitly in your prompt so that Claude searches the wiki and past RFCs and cites what has been tried before.